**`/security-review` or the Claude Security plugin? What's the difference?**

Both are on-demand security checks in Claude Code, and they differ in depth and reach.

`/security-review` is a one-time, single-pass review that runs when you ask. It looks only at the changes on your current branch.

The Claude Security plugin is the deep scan. Multiple agents search a repository or a diff for vulnerabilities, and the findings and patches are independently reviewed.

Run `/security-review` for one pass over your branch's changes. Pick the Claude Security plugin when you need the whole repository covered or want a more thorough look at a diff. Neither is the security-guidance plugin, which runs automatically on code that Claude is writing during a session.